**Cowork's pre-built plugin templates (February 24, 2026 additions)**

Cowork's library of pre-built plugin templates grew on February 24, 2026, when Anthropic added HR, Design, Engineering, Operations, Brand voice (by Tribe AI), Financial analysis, Investment banking, Equity research, Private equity, and Wealth management plugins. Anthropic said each one was designed with practitioners in the relevant field, so that its workflows, terminology, and outputs reflect how that work actually gets done.